A tool call with a long parameter, such as the text of a file, is a case where a developer might want the parameter streamed unbuffered. The Claude API offered that in beta starting June 11, 2025, with the condition that the streamed parameters also received no JSON validation. The feature was fine-grained tool streaming, switched on by the beta header `fine-grained-tool-streaming-2025-05-14`.